Decisions made at the appropriate level, with proper accountability, help security indirectly. That is the connection the Model Context Protocol's group governance rules draw between security and their own content, namely clear authority delegation and decision processes. No direct security implications are claimed. The assessment appears in SEP-2149, the Final Process SEP created on 2025-01-15 that governs MCP Working Groups and Interest Groups.